An operations manager at a trading company is listing which of the firm's freee products could be reached from Claude. His team uses freee for bookkeeping and staff matters, and a colleague asks whether other freee products are covered too.

The freee plugin's listing in the Claude marketplace has two descriptions, and their product lists differ, so he reads both. The English description names freee's product suite as Accounting, HR, Invoicing, Sales and Project Management. The Japanese description names seven products among those that can be connected: freee会計, 人事労務, 請求書, 工数管理, 販売, IT管理 and サイン.

The Japanese list is therefore the longer one, and IT管理 and サイン appear only there. It also ends with など ("and others"), so the seven names are given as examples of freee's various products. Both descriptions are at claude.com/marketplace/plugins/freee-connector.